Blocking a server built into Claude Code, such as Claude in Chrome, cannot be done by omitting it from an MCP allowlist, because built-in servers bypass that check. It takes a `deniedMcpServers` entry. Other servers do have to qualify: an unmatched server in `.mcp.json` stays unloaded, and `claude mcp add` turns it away. That matching happens against the managed allowlist, which a platform team creates by setting `allowedMcpServers` together with `allowManagedMcpServersOnly` in managed settings.